Gabriel hosts an MCP server for a warehouse inventory system. One client checks for updates far more often than he would like, and another stops reading while its agent thinks. He is sketching a custom "slow down" message to cover both.

The MCP Events extension (SEP-3415, created 2026-10-05) has no protocol-level flow control and relies on existing mechanisms that cover Gabriel's cases. For the client that polls with `events/poll`, `nextPollMs` lets the server throttle it explicitly. For push over `events/stream`, a long-lived request that delivers events as notifications, the server controls how often it checks upstream sources and delivers events. The client that stops reading is handled by the transport: TCP flow control throttles the server, and on stdio, OS pipe buffers have the same effect.